An IT director at a drug-discovery company is planning AI usage for a bioinformatics group whose members like to keep several long analyses going at once. He does not want them hitting a ceiling midway through their work.

Anthropic describes Claude Science as token-intensive. Scientists routinely run several long agentic analyses in parallel, and heavy users consume at a rate comparable to heavy Claude Code use. Because Claude Science draws down from the usage limits of each user's existing Claude plan, Anthropic tells organizations to plan usage limits accordingly and to expect heavy individual users to need Max- or Ultra-tier limits.

The scientists can track their own numbers. Inside the application, Settings → Usage lets a user monitor consumption, which gives the director's group a way to see who falls into the heavy category.